**A null key and an unsent token in the Anthropic TypeScript SDK's platform clients**

The platform's key variable is never read when a platform client of the Anthropic TypeScript SDK receives `apiKey: null`. A second credential rule in anthropics/anthropic-sdk-typescript concerns `authToken`, which the environment helpers pass. One platform client accepts that token but does not send it, and signs instead. That client is `AnthropicAws`.